**A new session that waits instead of executing**

Creating a Claude Managed Agents session without passing `initial_events` produces a session whose agent is waiting for input rather than executing. An agent that pauses for a tool confirmation, or that needs the next user message, is in the same state. In each of these cases the session's status reads `idle`. Managed Agents is in beta under the header `managed-agents-2026-04-01`.